After a near miss, a developer at a ticketing startup starts writing a CI script that scans Terraform changes and rejects anything that might wipe Claude from the on-call Slack channel. The provider already has a guard for this.

In Claude Tag (beta, Claude Enterprise organizations only), the resource `anthropic_beta_claude_tag_slack_channel` has a `deletion_protection` argument:

```hcl
deletion_protection = true
```

Three actions destroy the channel resource:

* running `terraform destroy`
* deleting the resource block
* changing the `slack` argument, which holds Slack's own workspace and channel IDs

While `deletion_protection` is `true`, the plan for each of these fails. The third action is the easy one to overlook, because editing an ID looks like an update but replaces the resource. The guard matters because destroying the resource removes the channel from Claude Tag with its sessions and memory, and that can't be undone.